**Q: How do I run the matter briefing in claude-for-legal's litigation plugin, and what if I forget the matter's ID?**

In the litigation-legal plugin of Anthropic's claude-for-legal repository, the `matter-briefing` skill is invoked with the matter's slug, the identifier used for that matter in the log and its folder:

```
/matter-briefing [slug]
```

The skill is also meant for plain requests such as "brief me on [matter]" or "where are we on [matter]". The slug is a required input. When it is missing or ambiguous, the skill tells Claude to ask you to pick from a list of active matters, so forgetting the exact slug leads to a choice from that list.